Content moderation and filtering, along with monitoring and reporting mechanisms, are two safety measures Anthropic suggests for products that incorporate its API(s) and serve minors. Content moderation and filtering is meant to block inappropriate or harmful content. Monitoring and reporting mechanisms are meant to identify and address potential issues. Both are examples from a non-exhaustive list of additional technical measures that organizations tailor to their own use cases.